While connecting a hotel booking assistant's backend to the Claude API through Okta, a developer reaches a field that asks for the issuer URL. She is unsure whether the bare Okta domain is enough.

She is setting up Workload Identity Federation (WIF), in which a workload trades a signed Okta token for a short-lived Anthropic access token. The issuer is the Okta authorization server that signs the token, and its URL includes a path that identifies the server:

```
https://<your-domain>.okta.com/oauth2/<auth-server-id>
```

If her team uses Okta's built-in default server, the path is `/oauth2/default`:

```
https://<your-domain>.okta.com/oauth2/default
```

A server with its own ID looks like `https://acme.okta.com/oauth2/aus1a2b3c4d5e6f7g8h9`. Okta places this same issuer URL in the `iss` claim of the access tokens that it issues to the service app.